**Need a fixture for unit tests: the reply we send Claude after a fine-grained streamed tool input fails to parse.**

This is the full block for the Claude API:

```json
{
  "type": "tool_result",
  "tool_use_id": "toolu_01A09q90qw90lq917835lq9",
  "is_error": true,
  "content": "{\"INVALID_JSON\": \"<the unparseable input you received>\"}"
}
```

Have the test assert that `content` is a string holding the serialized `INVALID_JSON` wrapper, which explains the escaped quotes, and that `is_error` is `true`. The block is for tools with `eager_input_streaming` enabled whose joined fragments turn out to be invalid or incomplete JSON. Production code should build the wrapper with a JSON library so that special characters are escaped. Add a second test for the exception: a strict tool call whose block stays open must not receive this reply, and it has to be absent from the next request.